**`left_click` and its `target` parameter**

`left_click` is a member tool of the Claude API's browser use tool (`browser_toolset_20260801`), and its `target` input says where to click. The target has two forms. An element reference comes from `read_page` or `find`, has `type` set to `"ref"`, and holds a `ref` value. A viewport coordinate holds `x` and `y`. Your executor, the code that drives the browser, must accept both, as this Python stub does:

```python
def click(target):
    if target["type"] == "ref":
        return f"clicked {target['ref']}"
    return f"clicked at ({target['x']}, {target['y']})"
```